**Memo to a budget owner: reading a two-column Claude API latency result**

Your engineers measured a latency lever that costs money, such as fast mode on the Claude API, so their report opens with two configurations next to each other. This memo explains what each part tells you.

**The left column** is the best configuration that costs no more per task than you pay today. It isolates what the changes deliver with no money added.

**The right column** is the best configuration within the cost limit you set. The distance between the columns is what the extra dollars buy.

**The four figures** in each column are seconds, quality, cost per task and the number of runs. Look at the run count early. A result from one run is only indicative and should be labeled that way, and every before-and-after comparison should state its tasks and runs.

**The lines underneath** give each kept change's contribution. If the changes were measured one at a time, each line is that change's own measured ratio, labeled as such. If the engineers ran a search over configurations, each line shows how the result moves when that one change is taken out. No billed run is made merely to fill these lines in.

**Special cases.** A single configuration can win on both counts, and the report then says so. If you gave a latency target, each result is marked as meeting it or missing it.

**The recommendation** picks one result and names what would change the choice. The decision remains yours.